**Q: The brand-guidelines skill in the Document Skills plugin is for applying my own company's branding, correct?**

No, the branding that it applies is Anthropic's. According to the Document Skills listing in the Claude marketplace, brand-guidelines "Applies Anthropic's official brand colors and typography to any sort of artifact that may benefit from having Anthropic's look-and-feel." The two things it brings are colors and typography, both taken from Anthropic's official brand. On the receiving end the description is broad: it names no single file type at that point and speaks of any sort of artifact, with the condition that the artifact may benefit from looking and feeling like Anthropic's own material.